**Q: Which app-level events does Claude Desktop on 3P send to my OpenTelemetry collector, and how do I control the verbosity?**

The desktop application's own events arrive on the stream whose `service.name` is `claude-desktop`. In Claude Desktop on third-party (3P), events on that stream include these:

* `desktop_ssh_sandbox_check_failed`
* `desktop_ssh_policy_check_failed`
* `desktop_local_policy_check_failed`
* `builtin_m365_call`
* `custom3p_token_limit_reached` (Claude Desktop 20.12914.0 or later)
* `lam_vm_edr_extension_install_completed`
* `lam_vm_edr_extension_install_failed`

Treat that list as examples of what the stream carries, not as a complete inventory. The log level for the `claude-desktop` stream comes from the configuration key `otlpDesktopLogLevel`, so that is the setting to adjust.